**I've done a fair amount of profiling by hand. My understanding is that the CodSpeed plugin feeds profiling data to Claude over an MCP server, and that Claude can then keep working on performance by itself. Have I got that right?**

Yes, that matches what the plugin's Claude marketplace listing claims. According to the listing, the CodSpeed plugin works via the CodSpeed MCP server, which is the connection that supplies Claude with the profiling information.

The listing says the plugin lets users "give Claude granular profiling context to pinpoint bottlenecks and autonomously iterate on performance via the CodSpeed MCP server." Two uses of that fine-grained context are stated there. One is pinpointing bottlenecks, meaning the places that limit performance. The other is iterating on performance autonomously, which is the part you described as Claude continuing the work by itself.